**Q: If I step up from Haiku to one of the bigger current Claude models, how do Fable, Opus and Sonnet differ?**

Claude Fable 5.2, Claude Opus 5.6 and Claude Sonnet 5.6 share several specs: a 1M-token context window, 128K max output on the synchronous Messages API, and adaptive thinking that is always on. Adaptive thinking means the model decides how much to think, steered by the effort parameter. The differences are these:

| Model | Input / output per million tokens | Default effort (Claude API) | Reliable knowledge cutoff |
| :---- | :---- | :---- | :---- |
| Claude Fable 5.2 | $8 / $40 | `high` | June 2026 |
| Claude Opus 5.6 | $4 / $20 | `medium` | October 2026 |
| Claude Sonnet 5.6 | $2 / $10 | `medium` | October 2026 |

Fable 5.2 has the highest price of the three and the earliest cutoff.